**Setup for the Commercial Counsel plugin is asking me "sales-side or purchasing-side." What's the difference, and does it really matter this early?**

It matters a great deal. Early in setup, the claude-for-legal Commercial Counsel plugin asks which playbook to build, because the answer flips nearly every playbook position, including liability caps, indemnity direction, termination rights and IP ownership.

A sales-side playbook fits when you sell your product or service. You are the vendor, and the deal is usually on your paper. A purchasing-side playbook fits when you buy from vendors. You are the customer, and the deal is usually on their paper. You can also choose both.